**Claude Cowork models with 500K and 200K context windows**

Claude Haiku 5.5 has a 500K token context window in Claude Cowork on paid Claude plans (Pro, Max, Ultra, Team, Enterprise). Claude Opus 4.6, Claude Sonnet 4.6 and Haiku 4.5 each have 200K tokens there. The context window is the amount of content, in tokens, that the model can take in. These sizes are specific to Claude Cowork; Claude Haiku 5.5, for instance, has 1M tokens in Claude chat and in Claude Code.